Colleagues in the same Claude Enterprise organization can receive a shared whiteboard or slide deck, but publishing it publicly isn't possible once customer-managed encryption keys (CMEK) are active. The organization's key protects such work when it lives in a conversation or the **Artifacts** tab. This is artifact content, and it spans Claude Whiteboards, Slides, Sheets, Motion, Docs, Data, Design, and beta design systems. The same assurance doesn't extend to the retired standalone Claude Design app (claude.ai/design), whose data may sit outside the key.